**I'm writing a pre-flight check that cleans up Claude Messages requests before they go into a batch. What should it look for?**

The Message Batches API, which processes Messages requests asynchronously in bulk, returns a validation error for a short list of settings. Have your check flag these:

- `stream: true`
- `speed`, the Fast mode parameter
- `fallbacks`, the server-side fallback parameter
- the async-tool features: `status` on a `tool_result` block and the `wait_20261101` tool
- `server_timeout_minutes`, the beta server timeout parameter
- `max_tokens: 0`, because each batched request needs a value of at least `1`

Almost any other Messages API request can be batched, including vision, extended thinking, server tools and most beta features.